Whether AI gives organizations a lasting advantage, or only incremental gains that level off within a quarter, was still unsettled in Anthropic's view as of April 30, 2026. Anthropic called this a "looming question" even while acknowledging that the gains in workplace AI adoption were significant. It posed the question in the article "Building AI agents for the enterprise."